**Q: Can Claude Code ping my phone when a long job is done? I keep walking away and forgetting about it.**

Yes. The Claude Code setting for this is `agentPushNotifEnabled`. It allows Claude to send a push notification to your phone whenever Claude decides one is worth sending, and a long task finishing is the typical example.

```json
{
  "agentPushNotifEnabled": true
}
```

Two conditions apply. In a local session, Claude can send a notification while Remote Control is connected, so keep that connection active. The key also delivers nothing by itself: you have to complete the mobile push notification setup steps as well. If you turned the key on and your phone stays silent, check the setup and the Remote Control connection first.